The file `fact-check.md`, which defines the `/fact-check` slash command of the research agent in Anthropic's claude-agent-sdk-demos repository, begins with YAML frontmatter, a block of metadata between two `---` lines. It sets two fields, `description` and `argument-hint`. The prompt that follows opens with a line containing the `$ARGUMENTS` placeholder, which is where the user's claim is inserted:

```markdown
---
description: Fact-check claims or verify information
argument-hint: "<claim or statement to verify>"
---

Fact-check the following claim: $ARGUMENTS
```